**Worked example: one replica too many on a Helm MCP tunnel**

Dana raises `gateway.replicaCount` in `values.yaml` for a Claude Enterprise MCP tunnel installed with Helm under the name `mcp-tunnel`. After the change, one new pod is `Running` but never becomes Ready. Each pod contains a tunnel client, and a tunnel accepts only a limited number of them.

*Step 1: read the symptom.* The new pod's tunnel client log repeats `relay authenticated`. A client that was refused at the tunnel's limit behaves this way: it waits and keeps repeating that line. The client's `doctor` command passes every check, which doesn't rule capacity out, since `doctor` passes on a full tunnel.

*Step 2: find the proof.* Dana's first search used `--since` and found nothing. She reads the log again without that flag, because `relay reports this tunnel at capacity` appears only in about the first minute of the wait. This time the line is there.

*Step 3: discard old evidence.* A second pod has an older copy of the same line, but it shows `2/2` under `READY`. On Helm, that combination needs no action.

*Step 4: make room.* Dana lowers `gateway.replicaCount` and applies the change, which stops a client she doesn't need and keeps the tunnel below its maximum.

Had her team needed to run at the limit on Helm, the fix would have been a change to the rollout strategy.

On a research preview tunnel, these steps hold only for release 3.0.0 or later.